Earlier reasoning can be put to use later in a conversation by those Claude models that keep it. For that reason, a tutoring chat on the Claude API that involves no tools does well to return the reasoning from previous turns, although nothing obliges it to. The recommendation concerns thinking blocks, and it hardens into a requirement only during a tool loop.